Claude Haiku 5.5 at `medium` effort passed 93% of attempts on Anthropic's Claude Managed Agents task set, where Claude Haiku 4.5, run as served, passed 62%. Token cost per attempt was about $0.010 USD for Haiku 5.5 and $0.041 USD for Haiku 4.5. Combining the higher pass rate with the cheaper attempts gives a cost about 84% lower per passed attempt. The comparison rests on one run per model.